**Q: What's the smallest body I can send to create a federation issuer in the Claude API, and what happens to the settings I skip?**

Two fields are enough for the beta endpoint `POST /v1/organizations/federation_issuers`, called with an `org:admin` OAuth access token:

```json
{
  "issuer_url": "https://token.actions.githubusercontent.com",
  "name": "github-actions"
}
```

The optional `jwks`, `check_jti` and `max_jwt_lifetime_seconds` fields fall back to defaults. Signing keys are obtained through OIDC discovery, so the example response to this request shows `jwks.type` as `discovery`. It also shows `check_jti` as `true`, which enforces single use for tokens carrying a `jti` claim. `max_jwt_lifetime_seconds` defaults to 3600. In discovery mode with no `discovery_base` set, the issuer URL must be publicly reachable over HTTPS so that Anthropic can fetch the discovery document.